**Q: I mark a remote session as agent-owned whenever there's no email address on it. A teammate says that's wrong. Who's right?**

Your teammate. In the Claude Compliance API's remote (cloud) session list, available to Claude Enterprise organizations, a session has either a user or an agent as owner, never both. Test `user` and `agent_id`:

- User-owned: `user` holds `id` and `email_address`, and `agent_id` is `null`.
- Agent-owned: `user` is `null`, and `agent_id` starts with `cagt_`.

A missing email proves nothing about agents, because `email_address` is `null` when the owner is no longer a member of an organization your key can read. In Python:

```python
if session["user"] is not None:
    owner = session["user"]["id"]
else:
    owner = session["agent_id"]
```